**Q: Suppose the spreadsheet I hand Claude disagrees with a figure it finds on the web. Which one ends up in the pitch deck?**

Your file takes priority. When source data has inconsistencies or conflicts, the pitch-deck skill in Anthropic's financial-services repository tells Claude to use data explicitly provided in the task files first. If Claude does take data from elsewhere, such as web search or external documents, it must flag that to you. The skill adds two further steps: Claude documents any discrepancies explicitly, and it adds a footnote that explains the choice of data source.